The NumbersGame Ramp plugin gives accounting firms detailed access to a client's Ramp records from within Claude. Users can search bills, card transactions, reimbursements and vendors. They can open a single bill together with its approval chain, and they can list the GL (general ledger) accounts and accounting fields. The Claude marketplace listing groups these abilities under the sample request "Show me the detail."